**AI Social Hub by MakeBox: two parts, a connector plus a workflow piece?**

Yes. The Claude marketplace listing for AI Social Hub by MakeBox shows exactly two items under "What's included." The first is AI Social Hub, the connector, which connects to `social.makebox.ai`. The second is `social-workflow`, which helps an authorized AI Social Hub & CRM user handle social content, customer conversations, bookings and sales. The two depend on each other in one direction: `social-workflow` does its job where the connector exposes the relevant tools.